A Go developer looking for the Messages API call in the Anthropic SDK will find it named `New`. It takes a context and an `anthropic.MessageNewParams` value (here `params`), then hands back both a message and an error:

```go
message, err := client.Messages.New(context.TODO(), params)
if err != nil {
	log.Fatal(err)
}
```

The matching calls elsewhere are `$client->messages->create(...)` in PHP, `client.messages().create(...)` in Java and `await client.Messages.Create(...)` in C#. Ruby, Python and TypeScript (with `await`) share `client.messages.create(...)`.